**Q: Caching sounds like storing my prompts. Doesn't that rule out zero data retention on the Claude API?**

No. Prompt caching is eligible for zero data retention (ZDR), although restrictions apply to Covered Models. Your prompts and Claude's outputs are not stored. What the feature holds is KV cache representations and cryptographic hashes, and these are kept in memory for the cache TTL, which is the lifetime of the cache entry. That lifetime is 5 minutes by default, with a 1-hour duration available at additional cost. After the entry expires, the representations and hashes are promptly deleted.